Nothing is supposed to be written to a matter workspace until the user has seen what changed and confirmed it. Before reaching that point, Claude is told to open `~/.claude/plugins/config/claude-for-legal/employment-legal/CLAUDE.md`, check that `## Matter workspaces` is populated there, and choose a subcommand from the first token of `$ARGUMENTS`. These instructions come from the matter-workspace skill, which keeps client engagements separate in the employment-legal plugin of Anthropic's claude-for-legal GitHub repository.